After a huge tagging job on customer messages, a marketing analyst faces millions of labeled rows. His team wants totals by region and by theme, limited to one product line, and then wants the result in the reporting tool they already use.

Rippit, the Claude marketplace plugin that gives Claude a data platform, supports both halves of that request. Claude can aggregate, pivot and filter results across millions of rows in Rippit, so it can narrow the data to one product line and summarize it by region and theme. Claude can also enrich worksheets in Rippit and export them for use in other tools. The analyst can ask Claude to build the summary and then export a worksheet for his team's reporting tool.